Priya is writing a Model Context Protocol (MCP) server for her company's parts inventory. She keeps a README that lists what the server can do, and client authors keep guessing wrong from it. She wants a machine-readable way to state what her server supports.

In the MCP 2026-07-28 schema, that is the job of `ServerCapabilities`, a type defined under `server/discover`. It describes the capabilities that a server may support and has seven fields, all optional: `experimental`, `logging`, `completions`, `prompts`, `resources`, `tools` and `extensions`. `logging` is deprecated as of 2026-07-28. Priya's server offers tools to call and resources to read, so she includes those two:

```json
{
  "tools": {},
  "resources": {}
}
```

The seven known fields are not a closed set. Any MCP server, Priya's included, can define its own additional capabilities.